**Forward or reject: MCP servers and custom parameter headers**

Forwarding an unfamiliar header while otherwise ignoring it is what the HTTP Semantics RFC requires of an intermediate server, and the Model Context Protocol (MCP) states the same as a MUST for its custom parameter headers. Rejection is required in a different case: when a server recognizes one of these headers and finds invalid characters in it, the request MUST be refused. Both rules belong to the Streamable HTTP transport in protocol version 2026-07-28 and concern headers named `Mcp-Param-{Name}`, which carry tool parameter values.